Kenji reviews pull requests for an open-source project that ships several Claude Code slash commands. Each contributor documents theirs differently, and he would like one checklist to hold them all against.

He can take it from the command template in `documentation-patterns.md`, a reference in the command-development skill of the plugin-dev plugin (GitHub repository anthropics/claude-plugins-official). The template keeps documentation in an HTML comment inside the command file. That comment starts with four metadata fields:

```markdown
<!--
COMMAND: command-name
VERSION: 1.0.0
AUTHOR: Team Name
LAST UPDATED: 2025-01-15
```

Eight sections follow, in this order: PURPOSE, USAGE, ARGUMENTS, EXAMPLES, REQUIREMENTS, RELATED COMMANDS, TROUBLESHOOTING and CHANGELOG. The comment then closes with `-->`.

Kenji's review becomes twelve items: the four fields that identify the command, its version, its author and its last update, and the eight headings that explain why it exists, how to run it, what it needs and how it has changed.